**Create RBAC Group (Claude organization API)**

`POST /v1/organizations/rbac_groups` is the Create RBAC Group endpoint of the Claude platform's organization API. It adds a new RBAC Group, a group of Users that can have roles attached to it, to the Claude Enterprise tenant. Any group made through this endpoint carries the source type `"direct"`. That value sets it apart from groups provisioned by an identity provider, whose source type is `"scim"`.

```
POST /v1/organizations/rbac_groups
```